An auction house writes catalogue entries for forty lots at once, each request carrying the same house style manual. All forty go out in the same instant, and none of them benefits from the manual having been processed already.

Timing is the cause. In Claude prompt caching, a cache entry becomes available only after the first response starts, so requests launched simultaneously have nothing to read yet. The fix is to send one lot first, wait for its response, and then release the other thirty-nine, which can read the stored prefix.

The entry is requested with `cache_control` set to `{"type": "ephemeral"}`; `ephemeral` is the only cache type supported. It lives for 5 minutes unless the request sets the 1-hour duration, so the remaining lots should follow within that window, or the batch should use the longer lifetime.